Server-to-Server OAuth and User OAuth are the two Zoom OAuth app types that the Token + Scope Playbook tells apart in its first step. Server-to-Server OAuth, also written S2S OAuth, serves backend automation and shows no user consent screen. User OAuth, which the playbook labels authorization_code / PKCE, serves per-user actions and involves user consent. The playbook is a troubleshooting file in the partner-built Zoom plugin in Anthropic's knowledge-work-plugins repository.